Product, privacy and compliance teams can all read the same regulatory brief, with an action table that follows one structure every time a rule drops, when they share one set of rules. In Claude Cowork, those rules, including jurisdictions and memo format, are given to Claude in conversation. Asking Claude to turn the work done so far into a skill, named for example /applicability-brief, captures them. After a review, and a save if Claude has not saved it, that custom skill is ready to share.